The next handler is one of the parameters that a function-style middleware receives in the Anthropic SDK, alongside the outgoing request. What it refers to depends on position in the chain. For a middleware with another one after it, the next handler is that following middleware. For the last middleware, the next handler sends the request with the HTTP client. The Python signature below names the two parameters `request` and `call_next`.

```python
def logging_middleware(request: APIRequest, call_next: CallNext) -> APIResponse[Any]:
```